**Create a Credential URL on Claude Platform on AWS**

Claude Platform on AWS serves the Create a Credential endpoint of the Managed Agents beta, which adds a credential to a vault, from a regional host. A client sends a POST request to the URL below. The AWS region, written here as `$AWS_REGION`, is part of the hostname, while the path `/v1/vaults/$VAULT_ID/credentials` names the vault that receives the credential.

```
POST https://aws-external-anthropic.$AWS_REGION.api.aws/v1/vaults/$VAULT_ID/credentials
```